**Q: Just confirming before I show this to my team: the Prior Authorization Review Skill can't finalize a decision unless a reviewer acts on it?**

Correct. In Subskill 2 (Decision & Notification) of Anthropic's Prior Authorization Review Skill, part of the Claude for Healthcare plugin, the professional must explicitly confirm, reject, or override the AI recommendation. The skill's README says: "No decision is finalized without human action." Subskill 2 loads the assessment produced by Subskill 1 (Intake & Assessment) and presents its recommendation for human review. It generates an authorization number if the request is approved, or documentation requests if it is pended. It also creates a provider notification letter and documents a complete audit trail.